Holding Admin or Billing in a Claude Console organization satisfies only half of what's needed to bring a Claude plan's monthly API credits into it. The same person needs the right standing on the plan, which means being the subscriber on Max or Ultra, or the Primary Owner or an Owner on Team. Having no Console organization isn't a blocker, since the claim flow can create one, as can the Console at platform.claude.com beforehand.